`time_bucket_width` (`timeBucketWidth` in Java and PHP, `TimeBucketWidth` in C# and Go) is a request parameter of the Usage and Cost Analytics API on Claude Platform (beta, header `analytics-usage-cost-2026-08-24`). When a request sets it, each period gets a row of its own, so one project can appear several times with the same ID and the same tag value. Grouping by another dimension has a similar effect, with one row per combination. Such repeated rows are expected.